Four values can be written as an organization-owned Plugin's installation setting in a Claude Enterprise organization: `auto_install`, `available`, `not_available` and `required`. A caller picks one for the target named in the path, which is the organization or an RBAC Group, and sends it in the JSON body of `POST /v1/organizations/plugins/{plugin_id}/installation_settings/{target}`. The field that carries the choice in this Claude Plugins API request, Set Plugin Installation Setting, is `installation_preference`.